Five proposed changes sit in a pull request for a construction-estimating assistant on Claude Fable 5.2, all meant to stop it invalidating earlier reasoning. The project has no quality tests, and the reviewer wonders which changes could alter answers.

Most preserved-thinking fixes, which stop edits to the history before a `thinking` block, preserve behavior: they change how the history is carried, not what the model is told. Three kinds don't, and they need an eval:

- replacing a compaction scheme
- choosing to drop thinking at a boundary
- changing what Claude is told or trusts, such as moving a file out of `system` or sending fewer reminders

A safety fix never waits for the eval. Lacking an eval doesn't halt the migration either. The team states the gap prominently, uses the drop count as a measurement, proposes any fix that removes an edit, and builds a minimal eval for those three kinds.